The Rootly MCP server, which connects AI agents to the Rootly incident management platform, includes a group of tools for alerts. Its Claude marketplace listing shows these eight among its tools:

```
attach_alert
create_alert
create_alert_event
create_alert_group
create_alert_route
create_alert_routing_rule
create_alert_urgency
create_alerts_source
```

Seven of the eight names begin with `create_`, and `attach_alert` is the exception. Only `create_alerts_source` uses the plural form "alerts" in its name.